**I have a few email addresses and honestly don't remember which one I typed on the Claude Duet waitlist form. Does it matter?**

It does matter. Access to the Claude Duet research preview is tied to the email address you gave on the waitlist. If that address doesn't match your Claude account, or doesn't match the Google or Apple account on your phone, that mismatch can be the reason you don't have access. People who already use Claude should enter the email address on their Claude account when joining. When the invitation comes, complete setup with the Apple or Google account linked to that same address. You also need a Pro, Max, or Ultra plan and an account in the US, India, Indonesia, Brazil, or Japan.